**Get Workspace Member (Claude API, beta)**

Get Workspace Member belongs to the Claude API's beta organization endpoints and retrieves one member of a workspace. It is a GET request:

```
GET /v1/organizations/workspaces/{workspace_id}/members/{user_id}
```

Two values in the path identify the member. The `{workspace_id}` placeholder takes the ID of the workspace, and the `{user_id}` placeholder takes the ID of the user.